The `slack-messaging` skill is one part of the partner-built Slack plugin in the GitHub repository anthropics/knowledge-work-plugins, where its file is `partner-built/slack/skills/slack-messaging/SKILL.md`. It offers guidance on composing Slack messages that are well formatted and effective, written in mrkdwn, the markup syntax Slack uses. The file opens with this front matter:

```yaml
name: slack-messaging
description: Guidance for composing well-formatted, effective Slack messages using mrkdwn syntax
```